**Q: Registration rejected by the auth server. Can my MCP client try again, or is that final?**

A retry is allowed. After an authorization server rejects a Dynamic Client Registration request, a Model Context Protocol (MCP) client MAY register again with one of two changes, according to revision `2026-07-28` of the specification:

- an adjusted `application_type`, the parameter set to `"native"` or `"web"`, or
- redirect URIs that conform to the authorization server's requirements for the given application type.

These changes address the redirect URI constraints that servers implementing OpenID Connect may enforce. Retrying is optional, and on a rejection the client SHOULD surface a meaningful error to the user or developer. Dynamic Client Registration is deprecated as of protocol version `2026-07-28`, so new implementations should use Client ID Metadata Documents.